`events/unsubscribe` finds the webhook subscription to remove by the key that `events/subscribe` uses: `(principal, delivery.url, name, arguments)`. Under SEP-3415 (MCP Events extension, Final, created 2026-10-05), the client provides `name`, `arguments` and `delivery.url`, while the authorization layer supplies `principal`. The derived subscription `id` is not a valid input. The method returns an empty `Result`.

```json
{
  "jsonrpc": "2.0",
  "method": "events/unsubscribe",
  "id": 3,
  "params": {
    "name": "incident.created",
    "arguments": { "severity": "P1" },
    "delivery": { "url": "https://proxy.example.com/hooks/client123" }
  }
}
```

The top-level `"id": 3` is the JSON-RPC request id.